An undo button in a Go screenwriting assistant restores the wrong text. The app assigns the writer's message to a second variable, edits that one, and keeps the first as the backup. Since the upgrade to v2 of the Claude Go SDK (API version `2026-10-21`), the backup shows the edit too.

In v1, `MessageParam` was a plain struct, and setting `duplicate.Content` changed only the copy. In v2 it is a union whose `OfUser`, `OfAssistant`, and `OfSystem` fields are pointers, so a copy points to the same message as the original:

```go
duplicate := original
duplicate.OfUser.Content = revised // original changes as well
```

To leave the backup untouched, build a separate message for the revised text:

```go
edited := anthropic.MessageParam{OfUser: &anthropic.UserMessageParam{
	Content: revised,
}}
```